FEV1 = 470% is the example of an implausible value that Anthropic's clinical-note-extract skill uses to show a number passing through extraction unchallenged. Related errors put a raw value where the percent-predicted one belongs, or exchange pre- and post-bronchodilator measurements. Rule 7 of the skill, which range-checks numerics, targets all of these. The skill's `failure-modes.md` files them as failure mode 7, unit/value confusion on numerics.